**When an MCP tool hands structured data back to my Rust client, the SDK checks that it's the right shape, doesn't it?**

It does not: `rmcp`, the Rust Model Context Protocol (MCP) SDK, leaves tool results unvalidated. The Rust client tutorial (docs version 2026-07-28) fills the gap with the `jsonschema` crate, which validates a tool's structured result against the schema that the tool declares, its `outputSchema`. Add the crate to `Cargo.toml`:

```toml
jsonschema = "0.59"
```

Then import its validator type:

```rust
use jsonschema::Validator;
```

The tutorial's client stores one compiled `Validator` for each tool that declares an `outputSchema`, in a `HashMap<String, Validator>` keyed by tool name. Tools with no declared output schema get no validator.